A Claude Desktop user who sees an **Extensions Disabled** dialog, along with an extension labeled **Disabled** and **Not allowed in your current organization.**, has an extension that their Team or Enterprise organization doesn't permit in that form. Either it was installed from the directory without being on the organization's approved list, or it was installed from an `.mcpb` file, the package format for a local MCP server. Claude Desktop turns off extensions in both situations when the organization's desktop extension allowlist is on.